**Cowork's in-app browser**

The in-app browser in Cowork lets Claude open and use websites in a browser pane during members' Cowork sessions. It can be enabled or disabled for an organization, and the Claude API's compliance activities feed (`GET /v1/compliance/activities`) records those changes as `org_cowork_browser_pane_enabled` and `org_cowork_browser_pane_disabled`. After the browser is disabled, Claude can no longer open or use websites in a browser pane in those sessions.